**Incremental conversation caching: purpose and per-request work (Claude Messages API)**

Incremental conversation caching is a prompt caching pattern in the Claude Messages API that marks the final block of the final message with `cache_control` on each turn. It is useful for maintaining context in an ongoing conversation without processing the same information again and again. When set up properly, each request reads the conversation up to the previous turn from the cache, shown in `cache_read_input_tokens`. It writes just the new assistant and user turns, shown in `cache_creation_input_tokens`.